**The 30-second limit on a browser pause in the Claude beta Messages API**

Thirty seconds is the longest pause that one call to the browser toolset's `wait` tool can request in the Claude beta Messages API, and 0 is the lowest value allowed. The length of the pause goes in `duration`, a required number measured in seconds, next to an optional `tab_id`. Together these fields make up the object `BetaBrowserWaitInput`.

```
BetaBrowserWaitInput
  duration: number   (minimum: 0, maximum: 30)
  tab_id: optional string or null
```